# Worked example: checking an MCP App with basic-host on Windows

A developer on Windows has written an MCP App, an interactive UI delivered by a Model Context Protocol server. The server has a `get-time` tool. The UI is a page, `mcp-app.html`, plus a TypeScript module, `src/mcp-app.ts`, which communicates with the host through the `App` class. The page loads the module with this tag:

```html
<script type="module" src="/src/mcp-app.ts"></script>
```

In PowerShell, from the project folder, she builds the UI and launches the server. The project's `build` script is `vite build` and its `serve` script is `npx tsx server.ts`.

```powershell
npm run build; npm run serve
```

The macOS/Linux form is `npm run build && npm run serve`. She has kept the default configuration, so the endpoint is `http://localhost:3001/mcp`.

Next she sets up basic-host, the test host that ships in the `modelcontextprotocol/ext-apps` repository, in another PowerShell window:

```powershell
git clone https://github.com/modelcontextprotocol/ext-apps.git
cd ext-apps\examples\basic-host
npm install
```

Running `npm start` in that directory starts the test interface. Because she wants it attached to her own server, she sets `SERVERS` to a JSON array containing the endpoint:

```powershell
$env:SERVERS='["http://localhost:3001/mcp"]'; npm start
```

A colleague on macOS or Linux would type `SERVERS='["http://localhost:3001/mcp"]' npm start`.

She opens `http://localhost:8080`, selects `get-time`, and calls it. Basic-host responds by fetching the UI resource and displaying it inside a sandboxed iframe. There she uses the app's controls and verifies that its tool calls work correctly.